How does Terraform stop managing a Slack channel without taking it out of Claude Tag? Cut the channel's resource block, put a block in its place that names the same resource address, and run `terraform apply`. For a channel resource labeled `support` in Anthropic's provider (beta Claude Tag API, Claude Enterprise organizations only), that looks like this:

```hcl
removed {
  from = anthropic_beta_claude_tag_slack_channel.support

  lifecycle {
    destroy = false
  }
}
```

The line that spares the channel is `destroy = false`, nested in the `removed` block's `lifecycle` block.